The code execution tool gives Claude an Anthropic-hosted container in which to run code through the Claude API. File and bash sub-tools are built into the container. Nothing is executed on the client side, since the tool is server-side and is simply declared in `tools`. It fits cases where Claude needs a sandbox for running code and the developer does not want to manage that sandbox.